**Choosing the model for Slack work**

Model choice for tasks given to `@Claude` in Slack happens at two levels. The default is set per channel, and an admin is the one who sets it. Someone who wants a different model for a particular piece of work can change it inside the thread. Together, the channel default and the in-thread switch are what Claude Tag offers in place of the `/model` command from Claude Code.